A JSON object with a `settings` array, an `api_keys` array, an `organization_id` and `type: "effective_organization_settings"` is what you get when you read the settings enforced on one linked organization. With cURL, send a Compliance Access Key and the version header `2026-10-21`:

```bash
curl --fail-with-body -sS \
  "https://api.anthropic.com/v1/compliance/organizations/91012d09-e48b-438e-a489-1bebfd8fa6f9/settings" \
  -H "x-api-key: $ANTHROPIC_COMPLIANCE_ACCESS_KEY" \
  -H "anthropic-version: 2026-10-21"
```

Replace the UUID with your own organization's. The path ending in `/settings` is the effective organization settings endpoint of the Compliance API.